Seven subjects are offered as examples of what an interactive, commentable architecture diagram can show: plugin/extension architecture, a data pipeline, an agent system, API architecture, a React component tree, a microservices map and a codebase architecture explorer. They make up the "Example topics" list in `code-map.md`, the code-map template of the playground skill in Anthropic's Playground plugin, found in the repository anthropics/claude-plugins-official.